A business development analyst at a small biotech starts mapping the rivals of a lead drug candidate on Friday afternoon and has to stop partway. On Monday she wants to continue without redoing the earlier work.

The asset-comps skill in Anthropic's anthropics/life-sciences GitHub repository handles this with waypoint files, which are the skill's resumable state. All of them live in one directory:

```
<workdir>/waypoints/
```

The skill gives Claude two instructions about these files: read them on startup, and write them after each phase. Because each finished phase is saved to disk, a later run can read what the earlier one stored. To see where her analysis stands, the analyst opens `<workdir>/waypoints/` and looks at the files written so far.